**Returning a `5xx` from a TypeScript or Python token verifier**

A failed introspection call should reach the client as a `5xx`, because a `401` would make it sign the user in again. In a Model Context Protocol (MCP) server that uses the TypeScript or Python SDK, the way to get that status is to throw from the verifier, the code where the token is validated. Python verifiers do this by raising an exception instead of returning `None`. TypeScript verifiers throw an error that isn't an `OAuthError`.